# Code review: a Python formatter for Claude Compliance API activities

This plain Python function formats items from the `data` array returned by `GET /v1/compliance/activities`, the Claude Compliance API activity feed.

```python
def describe(a):
    if a["type"] == "platform_webhook_endpoint_created":
        return a["workspace_id"]
    if a["type"] == "platform_workspace_created":
        return a["allowed_inference_geos"].split(",")
    if a["type"] == "platform_workspace_anthropic_human_review_updated":
        return "enabled" if a["current_value"] else "disabled"
```

**Optional common fields.** On vault, webhook endpoint and workspace objects, `type` is optional, as are `id`, `created_at`, `organization_id` and `organization_uuid`. Read them with `.get()`. Each object includes an `actor`, and code that inspects it must expect an APIActor, UserActor, UnauthenticatedUserActor or one of 9 more types.

**Webhook branch.** The lookup fails when no workspace was recorded, because `workspace_id` is then omitted. An organization webhook endpoint belongs to the organization rather than a workspace, so it has no ID like "wrkspc_01HX...".

**Geo branch.** Splitting suits a list such as "global,us", but "unrestricted" means every inference geo is allowed and is not a geo name. The field is also optional. Report `default_inference_geo` too, the geo used when a request names none.

**Human review branch.** The booleans `previous_value` and `current_value` show whether the workspace's Anthropic human review setting was enabled immediately before and after the change. Either can be missing or null, which should not print as "disabled".

```python
def describe(a):
    t = a.get("type")
    if t == "platform_webhook_endpoint_created":
        return a.get("workspace_id") or "no workspace recorded"
    if t == "platform_workspace_created":
        geos = a.get("allowed_inference_geos")
        if geos and geos != "unrestricted":
            geos = geos.split(",")
        return geos, a.get("default_inference_geo")
    if t == "platform_workspace_anthropic_human_review_updated":
        return a.get("previous_value"), a.get("current_value")
```